Checking only the allowed values of a tool's parameters leaves half of the HIPAA schema rule unchecked. The names given to parameters and the regular expressions that constrain strings must be just as free of protected health information (PHI), since the Claude API caches compiled schemas without the PHI protections that message content gets. For a tool using strict tool use (`strict: true`), the full list covers `input_schema` property names and `pattern` expressions alongside `enum` and `const` values.